Each Claude API user profile stands for one customer of your business, not for one person. A customer that is a company is covered by a single profile, regardless of how many people work there. The profile's `access_type` field records the relationship: set `"passthrough"` when the customer buys API access from you, and omit the field when the customer uses your product, since it defaults to `application`. This Python SDK call registers a product customer:

```python
profile = client.user_profiles.create(
    name="Example Corp",
    external_user_details={"reference_id": "cust-123"},
)
```